Generated code that breaks on first use is Fatima's main worry. She is a site reliability engineer starting an agent project and wants to know when Claude is allowed to call the job done. She is using `/new-sdk-app`, a command of the Agent SDK Development Plugin (agent-sdk-dev) in anthropics/claude-plugins-official that sets up Claude Agent SDK applications.

The command sets a condition: "Do NOT consider the task complete until the code passes verification". What counts as verification depends on the language. In a TypeScript project, Claude is told to run the type check and fix all type errors before finishing:

```bash
npx tsc --noEmit
```

In a Python project, Claude is told to verify that syntax and imports are correct. Fatima chose TypeScript, so a single remaining type error means that, under the command's instructions, the task is still open.